**Q: I'm running Claude Sonnet 5.5 on Claude Models on Google Cloud (Anthropic managed). Should I use server-side `fallbacks` with `"default"`, or the middleware I saw in the SDK?**

Server-side `fallbacks` is available in beta on Claude Models on Google Cloud (Anthropic managed), and the `"default"` form is included for Claude Sonnet 5.5, so you can send it. The beta that goes with the `"default"` form is `server-side-fallback-2026-07-01`.

The SDK class you saw, `BetaRefusalFallbackMiddleware`, is the replacement for the case where the API rejects the field. When that happens, remove `fallbacks` from the request and use the middleware instead. Vertex AI is different and doesn't support server-side `fallbacks`, but that limit belongs to Google's platform and not to this one.